**Wanting both a spare model and long outputs**

A developer-tools company generates release notes from large changelogs. It wants two safety nets: another model to take over when needed, and a way to continue a draft that pauses.

The second net is Resumable Messages, a beta feature enabled with the `resumption-2026-10-08` header, and it narrows the choice for the first. The Claude SDK's fallback middleware returns an error for any request that enables Resumable Messages, so the two can't be stacked. Server-side fallback is the one to use, where it is available.

Server-side fallback has a boundary when the SDK resumes automatically: only the first request of a turn can fall back on the server. If the release notes take several requests, the resuming ones can't switch models through server-side fallback, and the team should plan with that in mind.